**Briefing: what a brand review report contains**

**Subject.** The output format of the brand-review skill, part of the marketing plugin in Anthropic's knowledge-work-plugins repository. A user starts it with `/brand-review` or by asking to review, check or audit content against brand guidelines.

**Overall structure.** The skill tells Claude to present the review in four parts: Summary, Detailed Findings, Revised Sections, and Legal/Compliance Flags.

**Summary.** The opening part has three elements. The first is an overall assessment of how well the content aligns with brand standards, or of its general quality. A 1-2 sentence summary of the biggest strengths follows, and then a 1-2 sentence summary of the most important improvements.

**Detailed Findings.** Each issue that Claude finds goes into a table with four columns:

```
| Issue | Location | Severity | Suggestion |
|---|---|---|---|
```

A row therefore records what the problem is, where it sits in the content, how serious it is and what to do about it.

**Revised Sections.** This part sets original text beside suggested revisions for the most severe issues.

**Legal/Compliance Flags.** Any legal or compliance concerns are listed separately in this final part, together with recommended actions. A reader who needs only those concerns can go to that list without working through the style and voice findings in the table.